**Is Claude Desktop the only app that works with MCP servers? And do I need a Mac for it?**

*I'm just getting started with the Model Context Protocol (MCP). A coworker said I'd have to use Claude Desktop on a Mac to try my server. I run Linux.*

Your coworker is wrong on both counts. Claude Desktop is one MCP client among many, so it isn't the only application that can connect to an MCP server. It also isn't limited to Apple hardware: Claude Desktop runs on macOS, Windows, and Linux. You can use it on your Linux machine, or test with a different MCP client. Most MCP clients expose logs and connection state for debugging, so if you choose another one, consult that client's documentation for where to find them.